IP allowlists, encryption keys, and data retention settings (zero data retention included) configured in a Claude Console organization have no effect on requests that a linked third-party app makes for it. Those requests execute in the app's organization, while Anthropic sends the charges to the organization that approved the link. That split is how linked billing, currently in beta, is designed. Linking is a billing change, so it doesn't alter the terms or data arrangements covering the organization's use of Claude in that app.